Always allow, needs approval and blocked are the three choices for what a Claude connector (a link to a system like Gmail or Microsoft 365) may do, and they are set for each action rather than once per connector. On Team and Enterprise plans the Owner role makes this choice, along with the choice of which connectors are offered in the first place. Assigning particular connectors to particular groups is another Owner decision, available on Enterprise and not on Team.